**Connectors in Claude Enterprise and the three gates in front of them**

A connector gives Claude access to another application, such as a company drive, a wiki or a ticket tracker. With one in place, members bring their live work context into a conversation and no longer have to paste or upload it. Connectors are built on MCP, an open standard.

Because that reach carries risk as well as value, Claude Enterprise puts three separate gates between any connector and the member who wants to use it. Claude can access the connector's data only when all three are open.

The first is the **organization gate**. It determines whether the connector is available in the organization at all, and an Owner or Primary Owner sets it. While it is closed, nobody sees the connector, whatever their role.

Second comes the **role gate**, which an Owner or Primary Owner also sets. It determines whether a group's role includes the connector. A closed role gate affects that group only: other groups may have the connector while this member's group goes without it.

The third is the **member gate**, and it differs from the other two in who holds it. It determines whether the member has connected their own account, which authorizes Claude to act as them. By default only the member can take that step, and an admin cannot take it on their behalf. A connector that has passed the first two gates is granted but remains unusable until the member connects.

One consequence matters for planning. An Owner who has opened both admin gates still cannot guarantee, under the default arrangement, that the connector is live for the group it was scoped to.